**How to add an insurance quote tool to a Claude chatbot in Python**

These steps set up `config.py` for the car insurance chatbot in Anthropic's customer support guide, which uses the Anthropic Python SDK.

First, name the model. Second, define the tool as an entry in a `TOOLS` list, giving it a `name`, a `description` and an `input_schema`. The schema is of type `object`, types and describes each parameter under `properties`, and names the mandatory ones under `required`. Third, write the function that produces the number.

```python
import time

MODEL = "claude-opus-5-6"

TOOLS = [
    {
        "name": "get_quote",
        "description": "Calculate the insurance quote based on user input. Returned value is per month premium.",
        "input_schema": {
            "type": "object",
            "properties": {
                "make": {"type": "string", "description": "The make of the vehicle."},
                "model": {"type": "string", "description": "The model of the vehicle."},
                "year": {"type": "integer", "description": "The year the vehicle was manufactured."},
                "mileage": {"type": "integer", "description": "The mileage on the vehicle."},
                "driver_age": {"type": "integer", "description": "The age of the primary driver."},
            },
            "required": ["make", "model", "year", "mileage", "driver_age"],
        },
    }
]


def get_quote(make, model, year, mileage, driver_age):
    """Returns the premium per month in USD"""
    time.sleep(1)
    return 100
```

All five parameters are mandatory: two strings describing the vehicle and three integers. The function is a stub, meaning a placeholder. It waits one second to simulate a delay and answers 100 USD per month whatever it receives. When real pricing is available, swap the body for a request to an HTTP endpoint or a database query.

Last, import these names into `chatbot.py` together with `IDENTITY`, the system prompt that also lives in `config.py`, and pass them on the request with a `max_tokens` of 2048:

```python
from anthropic import Anthropic
from config import IDENTITY, TOOLS, MODEL, get_quote

client = Anthropic()
response = client.messages.create(
    model=MODEL,
    system=IDENTITY,
    max_tokens=2048,
    messages=[{"role": "user", "content": "I'd like to get a quote for my car insurance."}],
    tools=TOOLS,
)
```